`handleItem` in the TypeScript SDK services each item that a webhook-triggered drain claims for a Claude Managed Agents self-hosted worker. The items come from a non-blocking poller that stops on an empty queue:

```typescript
client.beta.environments.work.poller({
  environmentId,
  environmentKey,
  blockMs: null,
  reclaimOlderThanMs: 2000,
  drain: true,
  autoStop: false
})
```

Each claimed `work` item is then passed on:

```typescript
client.beta.environments.work.worker({workdir}).handleItem({
  workId, environmentId, sessionId, environmentKey, workSecret: work.secret
})
```

Run the whole drain as a detached promise rather than awaiting it in the HTTP handler, and keep the process alive until it ends.